**`Failed to run: Plugin directory does not exist: <path>` in Claude Code**

`Failed to run: Plugin directory does not exist: <path>` is a Claude Code plugin hook failure. It means the directory your session loaded the plugin's hooks from is gone from disk, and the hook doesn't run. Even if the message says to reinstall, the first step is a reload at the Claude Code prompt, which loads the hooks from the plugin's current directory:

```text
/reload-plugins
```